**Q: I still have `taskOutputMaxChars` in my Claude Code settings, but changing it does nothing for background task output. What value should it be?**

No value will help, because the key no longer has any effect. Claude Code v2.1.277 removed `taskOutputMaxChars` along with the `TaskOutput` tool that it sized.

Through v2.1.276, Claude read a background task with the `TaskOutput` tool, and this setting determined how many characters of the task's output Claude received inline. On current versions of Claude Code, the mechanism is different: a background task has an output file, and Claude reads that file with the `Read` tool. The leftover line in your settings file changes nothing on v2.1.277 or later.